**Q: If a sandboxed program on Windows ignores srt's proxy settings and dials out directly, the kernel stops it. Have I got that right?**

Yes. With Anthropic Sandbox Runtime (srt) on Windows (alpha), a connection that the sandboxed process makes itself can reach the internet only through the JS HTTP/SOCKS5 proxies listening in the proxy port range (default `60080–60089`). A process that strips its proxy environment and connects directly is blocked at the kernel by the Windows Filtering Platform egress fence.

The fence is not complete, though. It blocks the identities it can name and lets everything else through. That leaves two gaps for tokens a sandboxed process can put on a thread, in addition to traffic that system services carry for the process.